Priya has built a support-triage agent in Managed Agents, and a colleague has prepared the container setup it should run in. She now wants to start one actual run from her backend and needs to know the minimum request.

A run of this kind is a session, created in the Claude API (beta) with `POST /v1/sessions`. Only two body parameters are required. `agent` identifies which agent to run. `environment_id` is the ID of the environment, the resource that defines the container configuration for the session, and it must be 1 to 128 characters long.

```
POST /v1/sessions

{
  "agent": "AGENT_ID",
  "environment_id": "ENVIRONMENT_ID"
}
```

Priya replaces the two placeholders with her real IDs. Everything else in the body, such as `title`, `metadata`, `budget` or `resources`, is optional. The call returns the new session object.